Claude Opus 5 combines three thinking rules on the Claude API. Its internal reasoning is on by default: an unset `Thinking` field in the Anthropic Go SDK runs adaptive thinking, where the model decides when and how much to think. Its default effort is `high`. Thinking can be disabled with `OfDisabled` at effort `high` or lower, while pairing it with `xhigh` or `max` returns a 400.

```go
Thinking: anthropic.ThinkingConfigParamUnion{OfDisabled: &anthropic.ThinkingConfigDisabledParam{}},
```